**How to import MCP servers from Claude Desktop into Claude Code and handle the ones that fail**

The Claude Code command `claude mcp add-from-claude-desktop` brings MCP servers from Claude Desktop into Claude Code. You select the servers to import.

1. **Run the import.**

   ```bash
   claude mcp add-from-claude-desktop
   ```

2. **Read the output for failures.** One bad server doesn't cancel the rest. The command imports the other servers you selected and prints one line for each server it couldn't add. Before v2.1.205, the first failure stopped the import. A failure line looks like this:

   ```text
   Could not import my server: Invalid name my server. Names can only contain letters, numbers, hyphens, and underscores.
   ```

3. **Find the reason after the server name.** The name check is the most common one. Claude Desktop accepts characters such as spaces and periods in server names, while `claude mcp` permits only letters, numbers, hyphens, and underscores. Other reasons include a server configuration that fails validation and a server that your organization's MCP policy blocks.

4. **Repair an invalid name in one of two ways.**
   - Open `claude_desktop_config.json`, rename the server using only the permitted characters (for example, `my server` becomes `my-server`), and run `claude mcp add-from-claude-desktop` again.
   - Skip the importer for that server and add it directly under a valid name with `claude mcp add` or `claude mcp add-json`.